**I'm pretty new to all this. I want the faster Claude Code responses on Google Cloud's Agent Platform, and someone said I have to "pick the region." How, and when?**

You pick it with environment variables in your shell, and you do it before starting Claude Code. Each model that supports fast mode on Agent Platform has its own variable: `VERTEX_REGION_CLAUDE_5_6_OPUS` for Opus 5.6 and `VERTEX_REGION_CLAUDE_FABLE_5_2` for Fable 5.2. This example puts both models in the global region:

```bash
export VERTEX_REGION_CLAUDE_5_6_OPUS=global
export VERTEX_REGION_CLAUDE_FABLE_5_2=global
```

Fast mode, which trades a higher per-token price for lower latency, needs the global region or the US or EU multi-region. Setting the region doesn't turn it on, so run `/fast` once your interactive session has started.